**Case study: an online shop's Claude assistant outgrows its prompt**

Imagine a bicycle retailer whose Claude support chatbot began with a short prompt listing shipping rules. Over time the team pasted in product manuals, sizing advice and return terms. This is the pattern that leads to three known problems when all static and dynamic context goes into the prompt: high costs, slower responses and reaching context window limits.

**The manuals.** For this bulk of material the team adopts Retrieval Augmented Generation (RAG). An embedding model, such as one from Voyage AI by MongoDB, converts the information into vector representations. When a shopper asks how to adjust a brake, the system retrieves the information relevant to that question and leaves the rest out of the prompt, which makes it more scalable and responsive. In support systems with extensive context requirements, RAG has been shown to increase accuracy, shorten response times and lower API costs.

**The orders.** A second shopper writes, "Where is my order, and can I still cancel it?" The answer depends on real-time information, and embedding-based RAG is not sufficient for that kind of query. Tool use covers it. With tools connected to live data, the agent can look up customer information, retrieve the order details and cancel the order on the customer's behalf, so it both reads data and takes action. Anthropic's "tool use: customer service agent" cookbook recipe outlines the approach.

**The sorting rule.** The nature of the data decides the technique. Large bodies of context that are too costly to resend in every prompt go to RAG. Facts that must be current at the moment of asking, such as account balances or policy details, go to tools.